**Handling null alert fields from the National Weather Service API**

Alert properties such as `event`, `description` and `instruction` can arrive from the National Weather Service API as null, with the key still present. A default triggered by an absent key never takes effect in that case. The example MCP (Model Context Protocol) weather server, built on the TypeScript MCP SDK (2.0.0 or higher), needs strings for its alert output, so its `get_alerts` handler replaces the nulls using `??`:

```typescript
event: feature.properties.event ?? "Unknown",
description:
  feature.properties.description ?? "No description available",
instructions:
  feature.properties.instruction ?? "No specific instructions provided",
```